# Choosing a filter for List Memory Versions on Amazon Bedrock

The beta List Memory Versions endpoint returns the change history of a Managed Agents memory store on Amazon Bedrock. Its optional query parameters each answer a different question about that history.

**"What happened to this one memory?"** Use `memory_id` with the memory's `mem_...` ID. Renaming the memory does not break the filter, and it keeps returning versions after the memory has been deleted.

**"What changed during this period?"** Set `created_at[gte]` for the earliest moment or `created_at[lte]` for the latest. Each takes a date-time value and includes versions written exactly at that time.

**"Which changes were deletions?"** Pass `operation`. Every version records one kind of change, `created`, `modified` or `deleted`, and the parameter restricts results to the kind you name.

**"Which versions did I write myself?"** Send `created_by_me=true`. The response then contains only versions that the caller wrote through the API. The parameter is a boolean and is false unless you set it.

**"What did an agent write?"** Three parameters cover this, from broad to narrow:

- `session_id` selects versions written by an agent of the session with that ID.
- `session_thread_id` selects versions written by the agent of one particular thread.
- `tool_use_id` takes the ID of an `agent.tool_use` event and selects the version that this single tool call appended. A call that appended no version matches nothing.

For example, this request asks for deletions only:

```
GET /anthropic/v1/memory_stores/memstore_01Wf3kQ8tZxB2mVr7HcJ4aNd/memory_versions?operation=deleted
```